**The agents in my Claude orchestration mode run reviewed the wrong folder. Which flag points them at my repo?**

The location comes from where you start the script. The Python example's agents work in the directory from which you launch `orchestration_mode.py`, and its command-line argument is the task text. To review a repository, open a shell at that repository's root and run the command there:

```bash
python orchestration_mode.py "Review this repository for flaky tests and propose fixes."
```

Choose that spot with care. The agents' bash commands are written by the model and run directly on your machine without a sandbox, with several agents working in parallel during fan-out, so the directory and environment must be ones you are comfortable exposing.